# Decision Guide: Fable and Mythos Prices on the Claude API

The Claude Fable and Claude Mythos models come in versions 5.2, 5.1 and 5. Within each version the two models have the same prices, so access and version are the questions that settle cost.

**Can your organization use Mythos?** Claude Mythos 5.2, Mythos 5.1 and Mythos 5 have limited availability. Only organizations verified through one of Anthropic's verification programs, the Cyber Verification Program being one example, can use them. To ask for access, apply to whichever program covers your use case.

**Which version costs least?** All figures are USD per million tokens (MTok). Cache writes store a prompt prefix in the prompt cache, and cache hits read it back.

| Version (Fable or Mythos) | Base input | 5-minute write | 1-hour write | Cache hit | Output |
| :-- | :-- | :-- | :-- | :-- | :-- |
| 5.2 | $8 | $10 | $16 | $0.20 | $40 |
| 5.1 | $10 | $12.50 | $20 | $0.25 | $50 |
| 5 | $10 | $12.50 | $20 | $1 | $50 |

Version 5.2 is the cheapest in every column.

**Does the workload reread cached prompts heavily?** Versions 5.1 and 5 differ only here. Fable 5.1 and Mythos 5.1, like the 5.2 pair, bill cache hits at 0.025x base input, whereas Fable 5 and Mythos 5 use the standard 0.1x. Reading 200 million cached tokens costs $200 on Claude Fable 5, $50 on Claude Fable 5.1 and $40 on Claude Fable 5.2. A third multiplier, 0.05x, belongs to Claude Opus 5.6, Opus 5.5, Sonnet 5.6 and Sonnet 5.5, and no Fable or Mythos model uses it.